Lucía's setup for a Claude Code cloud session needs one config file committed to a public repository that isn't attached to the session. Fetching that repository's source archive returned a 403, so she has been pasting the file's contents into prompts.

She can fetch the file directly. In Anthropic-hosted sessions, committed files from public repositories arrive through `raw.githubusercontent.com`. That host is handled by the security proxy, the HTTP/HTTPS proxy for the VM's outbound internet traffic, instead of the GitHub proxy, which refused the archive because the repository wasn't attached.

One condition applies. `raw.githubusercontent.com` is on the default allowlist of domains, so the file stays reachable as long as the environment's network access allows that list.